A travel-booking agent is midway through a long session when the company suspends one partner airline. The backend needs to pass that instruction along as operator context that persists. At present it pastes the notice into the customer's next chat message.

Claude Managed Agents (beta) has an event for this: `system.message`. It appends privileged system-level context that applies to the accompanying turn and all subsequent turns. The backend sends the notice once, and it covers the rest of the session.

Only some models accept the event. If the primary model doesn't support it, the API rejects the event with `model_does_not_support_mid_conversation_system`. The developer should confirm that the agent's primary model accepts `system.message` and handle that error in the sending code, since a rejection means that the notice was not added.